Stopping an infringement of a trademark, copyright, contract or common-law right calls for a letter that names the right, documents the specific acts with dates and evidence, and makes four demands: cease immediately, remove, account for past use, and confirm compliance in writing. In Anthropic's claude-for-legal repository, such a letter also sets a compliance deadline, warns of litigation, injunctive relief, fees and statutory damages where applicable, and demands preservation of related documents, metadata and systems before the signature block. That outline is the cease-and-desist skeleton of the litigation-legal plugin's `/demand-draft` skill, which falls back on it when no seed doc has been provided.